Turn-scoped system messages (`role: "system"` entries with `clear_at: "next_user_message"`, in beta under the header `mid-conversation-system-clear-at-2026-08-21`) remain part of a Claude Fable 5.1 conversation's history after the API clears them. Deleting an earlier one, or rewriting it, counts as an edit to earlier turns. The consequence is that the thinking blocks that came after that message are invalidated. The safe pattern is to append a fresh copy on each turn and leave the old copies unchanged.